**Finding out that Cowork was turned off for an organization**

Disabling Cowork for an organization is recorded in the compliance activities that the Claude API lists at `GET /v1/compliance/activities`. This record is separate from the ones for individual Cowork features, such as `org_cowork_auto_mode_disabled` for the "Auto" permission mode or `org_cowork_browser_pane_disabled` for the in-app browser. The activity for Cowork itself has the type `org_cowork_disabled`, and its object name is `OrgCoworkDisabled`.